`.default_config(...)` and `.add_config(...)` are the two configuration methods on `BetaManagedAgentsAgentToolset20260401Params`, the Rust SDK's agent toolset type for Claude Managed Agents (beta). The former sets the toolset's default configuration, while the latter configures a single tool. The completed toolset is attached to an `AgentCreateParams` value with `.add_tool(toolset)`.

```rust
let toolset = BetaManagedAgentsAgentToolset20260401Params::new()
    .default_config(
        BetaManagedAgentsAgentToolsetDefaultConfigParams::new()
            .permission_policy(BetaManagedAgentsPermissionPolicy::auto()),
    )
    .add_config(BetaManagedAgentsWebFetchToolConfigParams::new().enabled(false));
```

These types are imported from `anthropic::types::beta::agents`.